A batch action, in Claude's computer use toolset `computer_toolset_20260801`, is a short planned sequence of desktop actions delivered in one response as several `tool_use` blocks. A typical case is `left_click`, then `type`, then `screenshot`. The response shape matches parallel tool use, with a single difference in handling: the application runs a batch's blocks in order instead of concurrently.